Only premium subscribers of a beer-brewing advisor could see a "how I worked this out" panel. Its developer had gated the panel on the belief that showing Claude's reasoning made each call more expensive, and free users got the answer alone.

That gate saves nothing on the Claude API. Thinking, the reasoning that Claude does before it answers, is billed as output tokens whether the response shows it or hides it. The `display` setting governs what is visible, and each of its values leads to an identical bill. The summary that would fill the panel adds no cost either, because writing the summary of the thinking carries no charge.

The developer can choose `display` purely on what brewers should see. Real savings come from elsewhere, such as a lower effort level, at which Claude thinks less often and more briefly, though hard tasks can lose quality.